**Q: Cloud recording from a Zoom App is start and stop only, no pausing. Right?**

No, pausing is there too. In the Zoom Apps SDK (`@zoom/appssdk`), `zoomSdk.cloudRecording(options)` accepts four values for `action`: `'start'`, `'stop'`, `'pause'` and `'resume'`.

```javascript
await zoomSdk.cloudRecording({ action: 'start' }); // 'stop', 'pause', 'resume'
```

The API reference in the Zoom plugin for Claude places this method among the Media APIs, along with a second recording method, `allowParticipantToRecord(options)`. That one identifies a participant by `participantUUID` and takes an `action`, which the reference shows as `'grant'`.

```javascript
await zoomSdk.allowParticipantToRecord({ participantUUID: 'uuid', action: 'grant' });
```